**Worked Example: Classifying Events as Expected or Unexpected**

These cases apply the definition of "unexpected" in FDA-Clinical-Protocol-Template.md, the Phase 2 and 3 protocol template in the clinical-trial-protocol skill of Anthropic's anthropics/healthcare repository. Each case compares an observed adverse event (AE) with the reference safety information that the protocol has identified, such as the Investigator's Brochure (IB) or approved labeling. Under the template, expectedness depends on which AEs have previously been observed, not on predictions from the intervention's properties.

*Case 1: greater severity.* The IB or package insert refers only to elevated hepatic enzymes or hepatitis, and a participant develops hepatic necrosis. The template classes hepatic necrosis as unexpected because it is more severe than what was listed.

*Case 2: greater specificity.* The IB or package insert lists only cerebral vascular accidents, and a participant has cerebral thromboembolism or cerebral vasculitis. Both are unexpected because they are more specific than the listed term.

*Case 3: mentioned only for the class.* The IB, package insert or device labeling mentions a reaction as occurring with a class of drugs or other medical products, or as anticipated from pharmacological properties or other characteristics, but does not specifically mention it for this study intervention. The reaction is still unexpected.

*Case 4: no IB.* When an IB is not required or available, the comparison is with the risk information in the protocol, as amended, and an event inconsistent with it is unexpected.

Cases 1 and 2 follow from the general rule: an AE or suspected adverse reaction is unexpected if the IB, package insert or device labeling omits it, or does not list it at the observed specificity or severity.